A cost estimate for an application built on the Claude Files API has to count the messages that use file content, since that content is billed as input tokens. Picture a TypeScript service that uploads a PDF, asks a question about it, reviews its stored files and then removes the PDF. Only the question incurs a charge for the file's content. The upload, the review and the removal are free; they correspond to `client.files.upload()`, `client.files.list()` and `client.files.delete()` in SDK 0.119.0 or later, with no beta header. Amazon Bedrock and Google Vertex AI don't carry this API.